Before a demo, a product manager at a digital health startup wants a list of everything an agent can look up in a sandbox record system without changing anything. In mcp-server-fhir, the experimental FHIR connector in the anthropics/healthcare repository, those are the read tools, each annotated `readOnlyHint`. There are twelve:

- `status()` and `capability()`
- `search_patients` and `get_patient`
- `search_conditions`, `search_observations`, `search_medication_requests` and `search_allergies`
- `search_document_references` and `get_document_content`
- `search_resource(type, params)` and `read_resource(type, id)`

Most of the tools name the kind of clinical data that they cover. The last pair is generic: `search_resource` takes a FHIR resource type and search parameters, while `read_resource` takes a resource type and an ID. Tools that sign in, save a local file or write to the server belong to other groups and do not carry the `readOnlyHint` annotation.